To learn whether delegating tasks to Claude is paying off for an organization, survey users periodically and tie the surveys to particular workflows. The answers should show which previously infeasible work now gets done, which business result that work connects to, and how people spend any time they have won back. Those three lines of inquiry are the recommended anchors for measuring the value of a rollout of Claude Cowork, Anthropic's product for multi-step knowledge work beyond coding.